An admin tool for a publishing house is supposed to put sign-off expiry dates on a shared calendar. The developer finds no expiry field and starts guessing one by adding a fixed period to the creation time.

That guess has no basis in the data. The Claude Compliance API's security posture response (`GET /v1/compliance/organizations/{organization_id}/security_posture`) carries no end date for an attestation, the sign-off recorded on a control. The attestation's `state` decides whether it is in effect, and `review_due` indicates that the end date has come. An end date that was saved can be found as the `review_date` of the attestation activity, and the calendar should use that value.

The cutoff matters for reminders. An attestation is no longer in effect from 00:00 UTC on its end date, so the end date itself is already too late, and a reminder belongs on an earlier day.